The `/security-review` command in Claude Code relies on a specialized, security-focused prompt. That prompt checks a codebase for common vulnerability patterns, including:

- SQL injection risks
- Cross-site scripting (XSS) vulnerabilities
- Authentication and authorization flaws
- Insecure data handling
- Dependency vulnerabilities

Anthropic named these five patterns when it announced the command on August 6, 2025.